**Same network settings for every teammate**

A science-education nonprofit builds an agent that prepares lab datasets on Claude Managed Agents. It needs a cloud environment with restricted networking that still permits package managers. Each volunteer has been retyping those settings from a chat message, with small differences every time.

An environment file synced by `ant apply` gives everyone one definition. The command belongs to Anthropic's `ant` CLI and needs version 2.18.0 or later. The file, for example `environments/cloud.yaml`, has no wrapper format: its content is the environment create body.

```yaml
# environments/cloud.yaml
name: summarizer-env
config: {type: cloud, networking: {type: limited, allow_package_managers: true}}
```

Here `config` selects the `cloud` type, sets networking to `limited` and turns on `allow_package_managers`. Running `ant apply environments/cloud.yaml` prints a plan, creates or updates the environment once approved, and stores its ID in `claude-lock.json`, which should be committed.